The cold-start-interview skill in Anthropic's legal-clinic plugin (claude-for-legal repository) tells Claude to pause for real answers during clinic setup. Part 0 of the interview has tap-through role and integration checks. The ethical preconditions and Parts 1–5, especially Part 4, which covers seed documents, require the supervising attorney to type answers or upload files. For those questions Claude says explicitly, "This one needs a typed answer — I'll wait," and does not move on until the attorney responds.